**Lab notebook: an afternoon of direct HTTP calls to Claude in Microsoft Foundry**

*13:05.* I fetched a Microsoft Entra ID access token with the Azure CLI command `az account get-access-token` and put it in the `Authorization: Bearer {TOKEN}` header. The first request returned `403 Forbidden`. This status suggests that my Azure account might lack the necessary permissions, so the thing to inspect is the Azure role-based access control (RBAC) role. I had none on the Foundry resource. An administrator assigned **Foundry User**, and **Cognitive Services User** is another example of a suitable role.

*13:30.* The next response was `Invalid model parameter`. The fix is to set `model` to the deployment name (C# and Go clients write `Model`) and to confirm in the Foundry portal that the deployment exists and is configured correctly. Ours exists under a custom name, which I had not used. Corrected, and calls succeed.

*14:40.* After a break, the same request failed with `401 Unauthorized`. Unlike the 403, this error points at the credential itself: the API key or the Entra ID token. My token dated from 13:05, and these tokens typically expire after 1 hour. A new token restored access.

*15:10.* I tried API key authentication for comparison and got `Invalid API key`. The correct value is shown in the Foundry portal: go to **Build** > **Models**, select the deployment and open its **Details** tab. Comparing it with my copy showed that I had dropped the last characters when pasting.